A recipe-publishing agent clicks correctly on the office's Linux test machine. On the editor's MacBook, the pointer travels twice as far from the top-left corner as it should, sometimes off the window altogether.

The cause is the Retina display. macOS Retina screens capture at a device pixel ratio of 2, meaning the image has twice the resolution of the logical coordinates used for clicking. Claude Opus 5.5, working through the computer use tool (`computer_toolset_20260801`) on the Claude API, answers in the pixels of the screenshot it received, so a button at logical (300, 200) comes back as (600, 400).

The developer can choose between two corrections: downscale the screenshot by 2x before sending it, or send it as captured and halve the coordinates before issuing the click. Only one of them is needed. A screenshot sent as captured must still fit the model's image size limits.